The `OfDisabled` variant of `anthropic.ThinkingConfigParamUnion` switches off thinking, Claude's internal reasoning, in Claude API calls made with the Anthropic Go SDK. Claude Opus 5 accepts it conditionally: effort, the cost-quality setting, must be `high` or lower. Paired with `xhigh` or `max`, the request returns a 400. Because Claude Opus 5 defaults to effort `high`, a request that leaves effort alone meets the condition.

```go
Thinking: anthropic.ThinkingConfigParamUnion{OfDisabled: &anthropic.ThinkingConfigDisabledParam{}},
```